# A request template for getting a new MCP tunnel connect token in Claude Enterprise

The engineer who runs a Claude Enterprise MCP tunnel often needs someone else to issue its connect token, because tokens are created by an Owner (the Owner or Primary Owner role). The tunnel client, a part of the tunnel stack, reads the connect token when it starts and disconnects soon after that token expires, which is why tokens get replaced.

Before sending anything, find out whether the tunnel is an existing research preview tunnel. Its page in claude.ai gives this away with a **Beta** badge, the label **Beta token**, or the absence of a **Connect tokens** section. For such a tunnel, read the "Upgrading from research preview" guidance first.

A request can be this short:

> Please open our tunnel's page from **Organization settings > Tunnels** (https://claude.ai/admin-settings/tunnels) in claude.ai.
>
> 1. Under **Connect tokens**, create a token. Every token must have a name of its own, so include today's date in it.
> 2. The value appears only once. Put it in our secrets manager so that I can collect it there.
> 3. Do not revoke the current token yet. I will tell you when no install uses it.

The third line protects the running service. Any install of the stack whose token is revoked disconnects, so the old token has to stay active while installs still depend on it.

When the token arrives, the engineer has two jobs. The first is to write down the new token's expiry. The second is to move every install that uses the old token over to the new one.